**Seeing `end_turn` on a thread means the session finished within budget, doesn't it?**

That inference is unsafe. In Claude Managed Agents (beta), a thread's final model request can do two things at once: push the session's spend past its budget and complete the thread's turn. The thread then reports `end_turn` on its own `session.thread_status_idle` event, while the session still reports `budget_reached`.

Code that needs to know whether the spend cap paused a session should read the session-level `stop_reason`, which arrives on the `session.status_idle` event. A check that looks only at thread events can mistake a budget pause for a normal finish.